What a proposal contains determines which of four types of Specification Enhancement Proposal (SEP) it is in the Model Context Protocol (MCP) project. A protocol extension goes on the Extensions Track. Describing or changing a process around MCP makes it a Process SEP. Community guidance or a design issue that adds no feature is Informational. A new protocol feature or implementation is Standards Track, and so is an interoperability standard supported outside the core specification.